**`l7_bypass_credentialed` finding**

`l7_bypass_credentialed` is a finding raised by the NVIDIA OpenShell prover, the gateway's check on proposed policy changes. It applies when a proposal lets a binary whose wire protocol the L7 (application-layer) proxy cannot inspect reach a host where a sandbox credential is in scope. The OpenShell v0.1.2 policy advisor guide lists these binaries: `/usr/bin/git`, `/usr/lib/git-core/git-remote-http`, `/usr/bin/ssh` and `/usr/bin/nc`. Protocols opaque to L7 are unbounded by L7 scoping, so the reviewer must decide whether to trust the binary with the credential.